Over several weeks Fatima, a data engineer, has tweaked how auto mode is configured in Claude Code, and she no longer remembers what the original setup looked like. Her plan is to undo each change from memory and hope she catches them all.

One command does the job. Claude Code 2.1.212, released on July 17, 2026, added `claude auto-mode reset`, which restores the default auto-mode configuration:

```
claude auto-mode reset
```

The command shows a confirmation prompt first. Passing `--yes` skips that prompt, which suits a setup script where nobody is at the keyboard to confirm:

```
claude auto-mode reset --yes
```

At her own terminal Fatima can run the first form and confirm when asked.